**`kubectl get service kubernetes -n default` and Amazon VPC CNI**

`kubectl get service kubernetes -n default` shows the `CLUSTER-IP` of the `kubernetes` Service. That address matters to the egress gateway of self-hosted Claude Managed Agents when Amazon VPC CNI enforces network policy on the cluster. In that case, add it as a `/32` to `egress.gateway.apiServerCIDRs` in `cma-values.yaml`, alongside the API endpoint's addresses rather than in place of them. On such a cluster, `apiServerPort` stays at `443`.